**`SDK_LiveTranscription_OperationType_Complete`**

`SDK_LiveTranscription_OperationType_Complete` is the value of the `SDKLiveTranscriptionOperationType` enum that signals a complete sentence in Windows Zoom Meeting SDK live transcription. The captions guide in the Zoom plugin (anthropics/knowledge-work-plugins) says it is the only type to process for final transcription text, because the other types represent partial or streaming results. To avoid streaming updates, the guide advises filtering by message operation type, which it writes in short form as follows.

```cpp
GetMessageOperationType() == Complete
```